The mcp-builder skill in Anthropic's anthropics/skills repository names TypeScript as the language in its recommended stack for MCP (Model Context Protocol) servers. Its reasons are high-quality SDK support and good compatibility in many execution environments, with MCPB given as an example. The skill adds a further claim: AI models are good at generating TypeScript code, benefiting from the language's broad usage, static typing and good linting tools.